**I already give Claude an XML template for our daily sales report. Can I also start the reply for it, or is it one or the other?**

Both can go in one request, provided the model supports prefilling (writing the start of the `Assistant` turn). Claude 4.6 and later models and Claude Mythos Preview do not. Put the full template with placeholder values in the `User` turn. A compact version:

```xml
<report>
    <summary>
        <metric name="total_revenue">$0.00</metric>
    </summary>
    <top_products>
        <product><name>Product Name</name></product>
        ...
    </top_products>
    <regional_performance>
        <region><name>Region Name</name></region>
        ...
    </regional_performance>
    <action_items>
        <item>Action item.</item>
        ...
    </action_items>
</report>
```

Then prefill the `Assistant` turn with the template's opening:

```xml
<report>
    <summary>
        <metric name=
```

The template defines the whole structure, while the prefill skips the preamble and enforces that structure.